A context and a batch ID look like all that a cancel request should need, yet Go code that cancels a Claude Message Batch (Messages API requests run asynchronously) must supply one more value. The Claude Go SDK expects a params struct after the batch ID even when that struct is empty. For cancellation, the third argument to `client.Messages.Batches.Cancel` is `anthropic.MessageBatchCancelParams{}`.

```go
_, err := client.Messages.Batches.Cancel(ctx, batch.ID, anthropic.MessageBatchCancelParams{})
if err != nil {
    log.Fatal(err)
}
```